An operations manager at a logistics firm needs three more quarters added to a cost model that someone else built. The last person who tried this used a different formula style, and the file now reads as if two strangers wrote it. He doesn't want a third layer.

Claude extends an inherited spreadsheet model by following the patterns and conventions of the original, so the new portion matches the old and the workbook stays coherent. Any new formula that Claude adds gets a comment.

He enables file creation in settings, uploads the workbook, and has Claude explain the structure first. Then he asks for the extension, for example: "Extend the model three more quarters, following the original author's patterns."